Deferring most of a tool list, or none of it, makes no difference to the input that Claude 5.5 and earlier models' strict mode grammar is built from: the Claude API uses every tool in the list. An application on those models can let tools load on demand through tool search and still keep grammar caching. The deferral setting, which acts independently of grammar construction there, is `defer_loading`.